A help widget that answers in prose can still have its output limited. The builder has Claude draw only on the company's own articles, and each reply is verified against them ahead of display. On Claude Platform, that verification uses citations, which can't share a request with structured outputs. This approach is the "use sources you control" guardrail, one way to give an offering the product-enforced limits that non-promptable status requires.